If you are writing new automation that sends member invitations for a Claude Console organization, plan your authentication first. Inviting members counts as a sensitive action, and a change dated January 7, 2027 removed sensitive actions from what an API key can do by default. The credential meant for this work is an access token, so authenticate those requests with one instead of an API key.